**I'm new to Claude Code permissions. I want a `Tool(param:value)` rule, but how do I learn what the parameters are called and what Claude actually sends?**

Trigger the tool once and read the call. In your shell, run `claude -p` with `stream-json` output and a prompt that calls for the tool you care about. This example requests a subagent on Opus, which Claude starts through the Agent tool:

```bash
claude -p "Use a subagent on Opus to list the test files" --output-format stream-json --verbose
```

Search the output for the `tool_use` block whose `name` is your tool, which is `Agent` here. That block's `input` contains the parameter names and values. The same method gives you the tool name, parameter names, and values for a rule on an MCP tool.